A member without admin rights can't provision a Console Admin API key (`sk-ant-admin...`) on Claude Platform, and a user in that position can't obtain an `org:admin` access token either, since both require the admin role. The Admin API, which manages an organization in code, also accepts a personal key or service account key scoped to the organization. What such a key can do is set by its linked account, whose permissions it carries.